**Q: I'm on Claude Pro and my chat history is a mess. Am I stuck with every conversation and whatever name it has?**

No. In Claude's consumer products, such as Claude Free, Pro and Max, and when accounts on those plans use Claude Code, you have three cleanup options. You can rename an individual conversation, delete an individual conversation, or delete several conversations in one go. The first two start from the conversation's name at the top of the screen, which opens "Delete" and "Rename" options when clicked. For bulk deletion, go to your Recents, check the conversations you want removed, and click "Delete Selected".